# A conversation about scoring advice in an evaluation harness

Two engineers discuss a harness for the Claude API advisor tool (beta), in which the request's model (the executor) consults a second model (the advisor) during generation.

**Priya:** I want to score the advice itself. My executor is `claude-sonnet-5-5`, the advisor is `claude-opus-5-5`, and reading `.text` gives me nothing.

**Marek:** Look at the type of `content` inside the `advisor_tool_result` block. Claude Opus 5.5 returns `advisor_redacted_result`. The payload is in `encrypted_content`, which you can replay on the next turn but never read.

**Priya:** Which other advisors do that?

**Marek:** Claude Opus 5.6 and Opus 5; Fable and Mythos at 5.2, 5.1 and 5; Sonnet 5.6 and Sonnet 5.5; and Haiku 5.5.

**Priya:** Then I'll use Claude Opus 4.8. It returns plaintext, doesn't it?

**Marek:** It does, as an `advisor_result` with a `text` field. Your executor won't take it, though. Sonnet 5.5 answers with a 400 when the advisor is Opus 4.8, Opus 4.7, Opus 4.6, Sonnet 5 or Sonnet 4.6, and each advisor that it accepts encrypts its output. With that executor there is no readable advice to score.

**Priya:** So the executor has to change.

**Marek:** Yes, if you want Opus 4.8. `claude-opus-4-8`, like `claude-opus-4-7`, pairs with seven executors: `claude-haiku-4-5`, `claude-sonnet-4-6`, `claude-sonnet-5`, `claude-haiku-5-5`, `claude-opus-4-6`, `claude-opus-4-7` and `claude-opus-4-8`. Choose one and define the tool like this:

```json
{
  "type": "advisor_20260301",
  "name": "advisor",
  "model": "claude-opus-4-8"
}
```

**Priya:** And the harness checks the `content` type before it touches `text`.